`subTransaction`, the TRES Finance GraphQL query for sub-transactions, accepts range, counterparty and method filters. The tres-rollup-rules skill in the TRES Finance plugin for Claude Code gives their exact names:

- Amounts use `amount_Gte` and `amount_Lte`.
- Fiat values use `fiatValue_Gte` and `fiatValue_Lte`.
- Dates use `timestamp_Gte` and `timestamp_Lte`.
- Counterparties use `sender_Identifier_In: [String]` and `recipient_Identifier_In: [String]`.
- One method is selected with `tx_MethodId: String`; alternatively, results can be grouped by `tx__method_id`.